It will not compile. A developer adding Claude to a Java hotel-concierge backend took a TypeScript example from Anthropic and converted it line by line, and now the method names are red in the editor.

The Anthropic SDKs spell the same thing differently in each language. The beta managed-agents namespace shows the spread:

```
TypeScript  client.beta.agents
Java        client.beta().agents()
Go          client.Beta.Agents
PHP         $client->beta->agents
```

A hand translation has to guess at such differences, so it is not a route to exact syntax. The target language's own repository is. Here that means opening `examples/` in `https://github.com/anthropics/anthropic-sdk-java` and starting from a runnable Java program.

This also applies to refusal fallbacks: middleware registration, fallback state and the server-side `fallbacks` parameter have native examples in Python, TypeScript, Java, Go, Ruby, C# and PHP. Rust has an `examples/` directory without those particular programs.